A genealogy app's research agent is about to get a much shorter list of permitted addresses, and the developer hesitates. The agent depends on uploaded census scans, notes it keeps about each family, and a GitHub repository of parsing scripts. Adding GitHub to the list "to be safe" seems prudent.

No extra entry is required. In a Claude Managed Agents (beta) cloud environment with `limited` networking, files, memory stores and GitHub repositories that you attach stay available to the agent whatever `allowed_hosts` contains (Java and PHP: `allowedHosts`; C# and Go: `AllowedHosts`).

The developer can attach the scans as files, the notes as a memory store and the scripts as a repository, then reserve `allowed_hosts` for the hosts the agent needs to contact. Leaving out the unnecessary host has a benefit, because a prompt injection could use any reachable host to copy files out of the sandbox.